**How do I turn off dynamic workflows in Claude Code just for me?**

*New here. I don't want Claude launching those multi-agent background scripts yet. What's the simplest way to disable them?*

The quickest is to open `/config` and toggle Dynamic workflows off. That choice persists across sessions.

If you prefer a file, add this to `~/.claude/settings.json`, which also persists:

```json
{
  "disableWorkflows": true
}
```

The third option is an environment variable:

```
CLAUDE_CODE_DISABLE_WORKFLOWS=1
```

Claude Code reads that variable at startup, so it takes effect wherever you've set it. Any one of the three disables workflows for you. Note that switching workflows off makes ultracode unavailable as well.